Macaly Cloud, a Claude marketplace plugin for building and publishing websites and web apps, includes a group of file and media tools among its 20 tools. There are seven in this group:

```
list_files
read_file
write_file
edit_file
upload_file
delete_file
list_media
```

Six of the names refer to files, and one, `list_media`, refers to media.